**Q: Plain `helm list` isn't how my colleague checked our Claude Enterprise MCP tunnel version. She added a flag. What was it, and which number matters?**

**A:** The command to use names `mcp-tunnel` with the `-n` flag:

```bash
helm list -n mcp-tunnel
```

The number that matters is the chart version. Releases of the Claude Enterprise MCP tunnel stack are listed under their Helm chart version, so an install that shows chart `3.0.0` is on release 3.0.0.

This method applies to a tunnel stack that was installed with `helm`. A Docker Compose deployment is identified differently: you find its release by the image digests in the `.env` file of the deployment directory.